**How many models on Anthropic's own Claude API let me choose the inference region, and is anything exclusive to it?**

Eighteen, and one is exclusive. Data residency on the first-party Claude API, where `inference_geo` sets the geography for inference, covers the same 18 models for the Messages API and for Claude Managed Agents: Claude Fable 5.2, 5.1 and 5; Claude Mythos 5.2, 5.1 and 5; Claude Mythos Preview; Claude Opus 5.6, 5.5, 5, 4.8, 4.7 and 4.6; Claude Sonnet 5.6, 5.5, 5 and 4.6; and Claude Haiku 5.5.

The exclusive one is Claude Mythos Preview. It is absent from the data residency models on Claude Platform on AWS and on Claude Models on Google Cloud (Anthropic managed).